Lowering the cost of innovation is what Rakuten believes AI agents will do, in the same way that the modern corporation was invented to bring down the cost of coordination. Both the historical claim about corporations and the expectation about agents were voiced by Yusuke Kaji, Rakuten's General Manager of AI for Business, when he spoke with Anthropic about the company's use of Claude Managed Agents.